**A ticket says "JWT-SVID from CyberArk SWA" and I've only ever used API keys. Can someone decode those terms?**

SWA stands for Secure Workload Access, the SPIFFE implementation inside Secrets Manager. The vendor is Idira, which was formerly called CyberArk, so both names refer to the same company.

SWA does two things for a workload. It gives the workload a SPIFFE ID, which identifies it, and it issues a JWT-SVID. SVID means SPIFFE Verifiable Identity Document. A JWT-SVID is a short-lived JSON Web Token (JWT) that carries the SPIFFE ID.

On Claude Platform, that JWT-SVID is what the workload exchanges for an Anthropic access token through Workload Identity Federation (WIF) in order to call the Claude API.